A bakery-supply wholesaler has written a Python process that should fetch agent jobs and run stock-report scripts on its own machine. The developer has an environment ID but nothing to authenticate with.

For a Claude Managed Agents self-hosted environment, open the environment page in the Console and choose "Generate environment key". The resulting `sk-ant-oat01-...` key covers that single environment's work queue. It goes in two places. The first is the client:

```python
environment_key = os.environ["ANTHROPIC_ENVIRONMENT_KEY"]
async with AsyncAnthropic(auth_token=environment_key) as client:
    ...
```

The second is `EnvironmentWorker`, the SDK helper that polls for work and executes tools, which takes it as `environment_key=`. TypeScript names these `authToken` and `environmentKey`.

Console-generated environment keys don't work against Claude Platform on AWS, where the worker uses AWS IAM (SigV4) or an AWS-Console-generated API key. They also don't work on Claude Models on Google Cloud (Anthropic managed), which uses Google Cloud credentials.